**Our hardened baseline controls who can log on as a service via Group Policy. What has to be in that list for Cowork in Claude Desktop?**

Add the built-in `NT VIRTUAL MACHINE\Virtual Machines` group, whose SID is `S-1-5-83-0`, to the **Log on as a service** right. Also check the opposite policy and keep that group out of **Deny log on as a service**. This applies whenever your security baseline manages the right, whether through Group Policy or MDM. Otherwise, Windows security policy can block the workspace for Cowork, the agentic workspace in Claude Desktop that runs commands in a virtual machine on each device. When preparing devices for Claude for Government, run the Cowork readiness check as an administrator so that it can read this right.